**Tokens, calls or seconds: which should I limit on a Claude API task?**

Match the limit to the problem you have. Limit seconds when a user is waiting, with a task timeout in your code and the elapsed time shown to the model. Limit calls when loops are the risk, with a cap on calls per task and a last-call message. Limit tokens when replies run long, with `max_tokens` on each response and a task budget across the loop. In each pair, the first item is enforced from outside the model, and the second is something the model sees and paces itself to.